**Auto mode blocked a harmless command and mentioned "earlier conversation content". I've retried five times with the same result. What now?**

Stop retrying, because the same conversation content will trip the filter each time. The Claude Code message includes `a safety check separate from auto mode blocked this request because of earlier conversation content`. It means something already in your conversation set off a safety filter on the API when auto mode sent the conversation to its classifier model. It says nothing about whether your command is safe. In an interactive session, switch to a different permission mode and approve the action when prompted. The other option is to start a fresh conversation that leaves out the triggering content.